Wanting to spare her accountants a click, Ingrid added one line to the configuration of a ledger MCP server in Claude Desktop on 3P so that it would sign people in by itself. The server then vanished from the app.

The line was `oauth.autoConnect`, which signs people in without a Connect press when the identity provider needs no prompt. In a `managedMcpServers` entry it has requirements, and the entry is not loaded if they are unmet:

- `clientId`
- `scope`, which must include `openid` unless `authFlow` is `broker`
- a sign-in server: `tenantId`, one `authorizationServer`, or `authorizationUrl` with `tokenUrl`

Ingrid's entry used browser sign-in and its scope lacked `openid`. The corrected object:

```json
"oauth": {
  "mode": "byo",
  "clientId": "<client-id>",
  "authorizationServer": ["https://login.example.com"],
  "scope": "openid ledger.read",
  "autoConnect": true
}
```